**Every `navigate` to a URL is being refused**

If Claude's browser agent can't open any address, look at the value given for its URL policy, the function that approves `navigate` URLs. Anthropic's SDKs refuse all URL navigation when that value is explicitly empty, which guards against a configuration lookup silently disabling checks.

```python
browser = MyBrowser(backend, url_policy=None)  # MyBrowser: your toolset subclass
```

The trigger in the beta browser toolset is `url_policy=None` for Python and `urlPolicy: null` for TypeScript. This protection doesn't extend to `undefined` in TypeScript, which counts as omitting the option and leaves URLs unchecked.